**`ClientOptions` for an `X-Api-Key` gateway in C#**

`ClientOptions` needs three settings when the Anthropic C# SDK v13 (Claude API version `2026-10-21`) sits behind a gateway that reads `X-Api-Key`:

```csharp
AnthropicClient client = new(
    new ClientOptions
    {
        ApiKey = null,
        AuthToken = null,
        ExtraHeaders = new Dictionary<string, string> { ["X-Api-Key"] = apiKey },
    }
);
```

`ExtraHeaders` carries the key in the header that the gateway expects. The `null` assignments stop a credential found in `ANTHROPIC_API_KEY` or `ANTHROPIC_AUTH_TOKEN` from going out with it.